# Archive or delete? Choosing how to retire a Claude Managed Agents session

Claude Managed Agents (beta) offers two ways to retire a session, and they differ in what survives.

**Choose archive when you still want the history.** An archived session stops accepting new events, and its history is preserved.

**Choose delete when nothing in the session is needed.** Deletion is permanent and takes the session's record, its events and its associated sandbox. Files that the session produced are scoped to it and are permanently deleted with its filesystem.

Shared resources don't need to influence the choice. Memory stores, vaults, skills, environments and agents exist independently of the session, so deletion leaves them alone. Files you uploaded through the Files API also remain.

An open workflow run matters for both options, and a session can be `idle` (waiting for input) while a run is still open:

| Operation with a run open | If it fails | If it succeeds |
| --- | --- | --- |
| Archive | 400 error, even when `idle` | The run ends |
| Delete | 400 error, even when `idle` | No `workflow_run` event reports the end of the runs |

The preparation is identical. Ask the agent to stop its runs in a `user.message`, or wait until every run has ended. Then make the call once the session is `idle`.

The Python SDK calls for checking status and for each option are:

```python
retrieved = client.beta.sessions.retrieve(session.id)
print(f"Status: {retrieved.status}")

# Keep the history:
client.beta.sessions.archive(session.id)

# Or remove the session permanently:
client.beta.sessions.delete(session.id)
```